# Which switch controls checkpointing where you run Claude Code?

Claude Code can snapshot the files Claude edits so that `/rewind` can restore them. The right control depends on the kind of session.

| Session | Goal | Control |
| :- | :- | :- |
| Interactive terminal | Stop snapshots | `"fileCheckpointingEnabled": false` in a settings file |
| VS Code extension's chat panel | Stop snapshots | `CLAUDE_CODE_DISABLE_FILE_CHECKPOINTING` |
| Desktop app's Code tab | Stop snapshots | `CLAUDE_CODE_DISABLE_FILE_CHECKPOINTING` |
| Agent SDK session | Start snapshots | The SDK's `enableFileCheckpointing` option |
| Bare `-p` run | Start snapshots | `CLAUDE_CODE_ENABLE_SDK_FILE_CHECKPOINTING=true` |

**In the terminal**, the key is enough. Once it is `false`, no snapshots are taken and `/rewind` cannot restore files.

**In VS Code or the desktop app**, use the variable instead of the key. It belongs in the `env` block of `~/.claude/settings.json` on the machine where the session runs:

```json
{
  "env": {
    "CLAUDE_CODE_DISABLE_FILE_CHECKPOINTING": "1"
  }
}
```

Terminal sessions honor this variable too, so one entry covers all three surfaces.

**In a non-interactive `-p` run or an Agent SDK session**, Claude Code ignores `fileCheckpointingEnabled`, which is why those sessions have their own ways of turning checkpointing on. One exception applies on Claude Code v2.1.331 or later: if your organization's managed settings set the key to `false`, checkpointing stays off in these sessions. The SDK option and the `-p` variable turn it on only when that managed `false` is absent.